**Two deployment directories on one Linux host**

One host might run two Docker Compose installs of the same Claude Enterprise MCP tunnel, with one of them currently shut down. Both must be covered after a setup token is revoked, each from its own deployment directory. The rule extends to Kubernetes: Helm installs sharing a cluster are handled separately, each by its own name and cluster context. A host that was added beside a running Docker Compose install uses its first host's certificate authority (CA). The step that gathers these values is printing the CA fingerprint.